**Is it safe to send the same sign-up twice?**

A newsroom developer's agent watches Slack messages through a remote MCP server. After a network timeout she can't tell whether her registration went through, so she wrote a workaround that cancels first and then registers again to avoid duplicates.

The workaround is unnecessary under the MCP Events extension (SEP-3415, created 2026-10-05, status Final). `events/subscribe`, the call that creates webhook subscriptions, is idempotent within the caller's subscription scope. If a subscription with the same scoped key exists, the server resets its TTL (lifetime) and updates the mutable fields in place. If the subscription has expired, or the server restarted and lost it, the server creates a fresh one using the `cursor` she supplied as its starting position.

She can simply repeat the call with her last persisted cursor. That same repeated call is how clients keep subscriptions alive.